# Handoff note for the next owner of the hotel availability agent

This service uses programmatic tool calling on the Claude API with Claude Opus 5.5 and the `code_execution_20260120` code execution tool. Claude writes code in a container, and that code calls our `check_rooms` tool. The response pauses until we send the result back. Four things are worth knowing before you change anything.

**The clock you can see is the wrong clock.** The paused response carries an `expires_at` timestamp, but it falls after the call has already timed out. Claude's code gives up waiting after about 4 minutes. Send each result as soon as you have it, and if the booking backend slows down, consider making the tool itself faster.

**Don't force `check_rooms`.** Its `allowed_callers` field, which lists who may call the tool, omits `"direct"`. Naming such a tool in `tool_choice` returns an `invalid_request_error`. We leave it out of `tool_choice` so that Claude calls it from code. If forcing it ever becomes a requirement, `"direct"` has to be added to `allowed_callers` first.

**Related requests share a container.** A guest's follow-up questions reuse the container from the first search, which maintains state. Watch the container IDs in the logs to confirm that reuse is working properly.

**New tools get tested alone first.** Exercise a tool independently before enabling programmatic calling for it. After that, keep logging every tool call and result so the flow can be traced, and read the `caller` field on a call to confirm that it was programmatic.